**`manifestSha256` and `sha256` for web-hosted design systems**

`manifestSha256` and `sha256` let Claude Desktop on third-party (3P), version 6.6395.0 or later, take design system plugins from a web server other than the organization's inference gateway or bootstrap server. The first is set in the marketplace's entry, and the second is set for the plugin's archive in `marketplace.json`. Both are needed. They concern a plugin marketplace that is a file on a web server instead of a Git repository. Without them, such a file for design systems is served from the inference gateway or bootstrap server.